# Troubleshooting: missing or low cost in the Claude Desktop on 3P status line

These entries apply to the program set in `sessionStatusLine` for Claude Desktop on third-party (3P), which receives the session's estimated cost as `cost.total_cost_usd` in its JSON input and prints the line shown above the message box.

**The input has no `cost` field.** There are three causes to check. `inferenceModelPricingEnabled` may be off. The session may lack a priced estimate, as it does until Claude Desktop records the first turn's cost, or when every model used so far has no price. Or Claude Desktop couldn't read its usage ledger, where it keeps these estimates locally. Whatever the cause, the program shouldn't display $0.

**The line says $0 on a new session.** Look at where the script came from. Claude Code's status line sends `cost` every time, along with many other fields, so a script written for it may default to 0 or read fields that Claude Desktop doesn't send. Claude Desktop's input is limited to the session ID, the model and the cost.

**The total seems too low and the gateway uses aliases.** An opaque gateway alias, or any model ID that can't be matched to a Claude model, adds nothing to the sum, and the input gives no sign that the sum is partial. Add a rate for the ID in `inferenceModelPricing`. Usage from before the rate was set stays uncounted.

**The cost changes a few seconds after the answer ends.** This is expected. The turn is added once its result arrives, which can be delayed, for example by a Stop hook that runs first. The program can run twice for that turn, and the earlier run may not include it.

**The figure doesn't match Claude Code.** The two totals can differ, for example after `/clear`.